**`ANTHROPIC_DEFAULT_OPUS_MODEL` and `ANTHROPIC_DEFAULT_SONNET_MODEL` with a Claude apps gateway**

`ANTHROPIC_DEFAULT_OPUS_MODEL` and `ANTHROPIC_DEFAULT_SONNET_MODEL` are what you set to stay on an older Opus or Sonnet behind a Claude apps gateway. They became relevant when Claude Code 2.1.352 (December 17, 2026) updated the gateway's defaults. That release also improved `/model` behind a gateway, so that it showed the Opus, Sonnet and Haiku versions the gateway offers.